**Q: MCP already had conformance tests for SDK tiering, so why add another hurdle to the SEP process? What was actually broken?**

Nothing kept the tests in step with the specification. As SEP-2484 (created 2026-03-27) described it, SDK maintainers turned the Model Context Protocol's English prose into code and hoped their reading matched everyone else's. Tests came late or never, and sometimes showed that two supposedly compliant SDKs disagreed. That weakened SEP-1730 (SDK Tiering), whose percentages are measured against the conformance suite: with a lagging suite, an SDK could score "100% compliant" and still lack major features. Making a conformance scenario a condition of `Final` for in-scope Standards Track proposals forces the suite to grow at the same pace as the spec.